New credits arriving in the middle of a month do not reset a Claude Console organization's spending count, because two different clocks are involved. The plan's billing cycle (a monthly schedule for annual plans) determines when the API credits bundled with Claude Max, Ultra, and Team plans are refreshed. The first of each calendar month determines when the organization's monthly spend cap starts over.